**I've been building agents for a while, and everyone keeps telling me to write better evals. A colleague said the Code with Claude session on eval-driven agent development tackles that for fuzzy outputs, where all you can say is that something looks bad. Is that right?**

Yes, with slide decks as the specific case. Anthropic's description of the San Francisco session calls "Build better evals" the most repeated advice in AI engineering, and says the hard part is doing it when the output is a slide deck. An eval here means scoring an agent's output. The stated goal is that attendees leave knowing how to turn "this looks bad" into a number they can move, and that they have a working eval loop to prove it.